A tabletop game studio asks Claude to write whole campaign books in single calls. The developer sets a very large `max_tokens`, sends an ordinary request and waits. Some calls fail after a long silence, with nothing returned.

An idle connection is a possible cause. Some networks drop idle connections after a variable period of time, which can make a Claude API request fail or time out without a response from Anthropic.

Two options suit long-running requests, especially those over 10 minutes. The streaming Messages API delivers the response as a series of events. The Message Batches API lets the application poll for results, so it does not need an uninterrupted connection.

The studio should avoid setting a large `max_tokens` value unless it uses one of these two. The developer can either stream each campaign book or submit the work through the Message Batches API and poll for the finished text.